Hand-written code that appends each delta of a Claude API stream to a buffer duplicates work that the C# SDK already does. Deltas are incremental updates, useful for tasks such as showing text as it arrives, but they should not be pieced together to reconstruct the reply. Content, tool inputs, stop reason and usage all end up in one object that the SDK builds. That object is the final `Message`, obtained from either `.Aggregate()` or `aggregator.Message()`, with one approach per stream because each pass is a new request.